**Which verification routine fits an Access Transparency checkpoint signature**

A verifier for the beta Access Transparency transparency log in Anthropic's Compliance API can meet two signature forms on a checkpoint, the log's signed note. In one, the note body (the bytes ahead of the blank line, final newline included) is hashed with SHA-256 and signed with ECDSA P-256, encoded as ASN.1 DER. In the other, the note body is signed with ML-DSA-65 from FIPS 204, and the context string is left empty. The signing key's `algorithm` field tells them apart: `ecdsa_p256_sha256` marks the first form and `ml_dsa_65` marks the second.